**"Missing in DeBank" in tres-asset-balance-validation**

The tres-asset-balance-validation skill in the TRES Finance plugin for Claude Code gives the status Missing, shown as a grey badge, to an asset that is in TRES Finance but not found in DeBank. According to the skill, such assets are typically spam or airdrop tokens that DeBank filters out. It names HEX and ASCZBR as examples of these tokens.